**Reading one result line from the outside in**

Output from the Claude API's Message Batches API, which processes Messages requests asynchronously in bulk, is a `.jsonl` file. Each line is a valid JSON object that describes a single request, and it follows the API version of the request that created the batch. A shortened line looks like this:

```jsonl
{"custom_id":"my-first-request","result":{"type":"succeeded","message":{"model":"claude-opus-5-6","stop_reason":"end_turn"}}}
```

A careful reader works inward through three layers.

*The outer layer* has two keys. The `custom_id` says which request the line belongs to, and `result` says what became of it.

*The middle layer* is `result.type`, which decides where to look next.

*The inner layer* depends on that type. For an `errored` result, the question is whether resending will help. In the Anthropic Python SDK, where `result` is one streamed item, the error type is found at `result.result.error.error.type`. The value `invalid_request_error` means that the request body must be fixed first, whereas a server error allows a direct retry.

For a `succeeded` result, the inner layer is the message, and two features call for a closer look at it:

- **Structured outputs**, where the request supplies a schema for the response. The result can, rarely, fail to match the schema, so read `stop_reason` before using the content. A stop reason can reveal the mismatch on models later than Claude 5.5.
- **Resumable Messages**, where a turn can pause and be continued with a resumption token. The line may represent a paused turn. Check for the pause and resume promptly, because the token can expire shortly after the batch ends.